**Q: How big a job is it to get the hill-climb viewer to show runs saved in our own layout? I'm assuming I have to convert everything to the standard files.**

A small adapter does it instead, typically a few dozen lines. The full viewer in the claude-api skill's `/claude-api hillclimb` tooling, `build-report.mjs`, can display a run directory of a different shape this way. The adapter has three jobs:

1. Assemble `Turn[]`, the transcript turns, from your raw content blocks.
2. Compute `RepResult.perf` from `usage`.
3. Declare your metrics.

You then hand it to `render()` directly. Write it according to the skill's report schema guide in the `shared/evals/report/` directory. Adapters are a full-viewer feature, so this route needs `build-report.mjs` on disk and not only `build-report-lite.mjs`.